A garden center chain keeps an approved-models sheet with two rows: "Claude 4 series" and "any Haiku". A developer now wants an agent that enters plant deliveries into a stock program on a shop desktop, and needs to turn those rows into exact names.

The work suits the computer toolset in the Python or TypeScript SDK, through which Claude gets screenshots and uses the mouse and keyboard. For the beta browser and computer use SDK toolsets, each row resolves to exactly one model. Claude Opus 4.8 (`claude-opus-4-8`) is the only Claude 4 series model listed, and Claude Haiku 5.5 (`claude-haiku-5-5`) is the only Haiku model listed.

Platform choice does not narrow this further. Both models appear on the Claude API, both Claude Models on Google Cloud offerings, Amazon Bedrock, Claude Platform on AWS and both forms of Microsoft Foundry, always through the Messages API.